# Decision guide: git across several repositories and worktrees in Claude Code

This guide covers behavior introduced by Claude Code 2.1.325 on November 13, 2026. A git worktree is an additional working folder attached to one repository.

**You want Claude to read the history of a second repository without prompts.** Choose the `--add-dir` flag over the `additionalDirectories` setting:

```bash
claude --add-dir ../shared-lib
```

The release made read-only git commands ask first in any repository that isn't the project's or one you trusted, and only naming it with `--add-dir` runs them prompt-free.

**You want a sandboxed command to edit `.claude` in that added directory.** Plan on a refusal. Version 2.1.325 made the sandbox refuse sandboxed writes to `.claude` settings, skills, agents, commands and hooks in added directories, matching the rule for the launch folder. It also added a note that tells Claude when a sandboxed `git checkout`, `git stash` or autostash pull could not update protected files, those in `.claude` among them.

**You want to automate a bisect or set up repository maintenance.** An isolated worktree session or agent is the wrong place for it. The release changed worktree isolation to refuse `git bisect run`, `git maintenance register|start` and the set-up commands of `scalar`. The session or agent is told what still works.

**You create worktrees through a `WorktreeCreate` hook.** Have the hook print the real path. The release changed EnterWorktree to refuse a hook path that passes through a symlink inside the project.